**Newbie question: why does every request need a user profile ID when we offer Enterprise Frontier Safeguards on Claude?**

Because a workspace alone doesn't show whose request is whose. One workspace with Enterprise Frontier Safeguards (EFS) on can carry requests from many of your customers, so each request carries the ID of a user profile.

A user profile is an API record. It lets Anthropic tell one customer's or application's requests apart from your own requests and from those of your other customers. The ID is present in both custody arrangements of this beta offering: requests to your EFS workspace each carry a user profile ID, and requests to a customer's linked workspace carry that customer's user profile ID.